**Anthropic's inventory agent example for thinking with tools**

"Build an agent that thinks across tool calls" is Anthropic's example of pairing Claude's thinking feature with tool use on the Claude API. It builds a small inventory agent that does two things: it reasons between one tool call and the next, and it keeps that reasoning from turn to turn. In a tool loop the application sends Claude's thinking blocks back, unchanged and with their signatures. With adaptive thinking, Claude skips reasoning on requests it can answer directly, and no effort level guarantees a thinking block, so agent code should tolerate responses without one.